**Q: Do I have to give my Claude Code scheduled task full internet access just to reach two extra domains?**

You don't. In the **Edit cloud environment** dialog for one of your own environments, select **Limited** under **Network access** and enter the two domains in **Allowed domains**. Check **Allow package managers** if runs should also reach the default allowlist alongside your domains. **Full** is the option for unrestricted access.

Click **Save changes**, then close the **Edit scheduled task** dialog behind it. The new policy applies from the next run. Organizations with the unified HIPAA configuration applied follow a different procedure, and these steps don't apply to them. Cloud scheduled tasks in Claude Code are in research preview.